**I've only ever used stdio servers with Claude Code. Now my MCP server is running over Streamable HTTP on localhost. What's the command to hook it up?**

Use `claude mcp add` with the HTTP option, a name, and the server's URL:

```bash
claude mcp add --transport http rooms-http \
  http://localhost:8000/mcp
```

If your first terminal is occupied by the running server, type this in a second one. The `--transport http` option lets Claude Code know that the server uses Streamable HTTP. The name `rooms-http` is only an example, and you can pick your own; here it sets the HTTP version apart from a stdio version named `rooms`. Claude Code can reach the `localhost` address because it runs on the same computer as the server.